**Briefing: Contact Center, Virtual Agent, Phone, and their supporting guides**

*Scope.* The partner-built Zoom plugin for Claude, kept in anthropics/knowledge-work-plugins, has a cross-product skill named `zoom-general`. Its use-case index reaches beyond meetings to Zoom Contact Center, Virtual Agent, and Zoom Phone.

*Contact Center.* Two guides apply. "Contact Center Integration" connects Contact Center signals into external systems. "Contact Center App Lifecycle and Context Switching" implements event-driven engagement state and safe context switching inside Contact Center apps.

*Virtual Agent.* "Virtual Agent Campaign Web and Mobile Wrapper" deploys campaign-based chat across a website and Android/iOS WebView wrappers. "Virtual Agent Knowledge Base Sync Pipeline" automates knowledge-base ingestion in one of two ways, a web sync strategy or a custom API connector.

*Phone.* "Zoom Phone Smart Embed CRM Integration" brings together Smart Embed events, Phone APIs, and CRM workflows, and it includes migration-safe data handling.

*Backend and readiness tools.* "Rivet Event-Driven API Orchestrator" builds a Node.js backend in which Rivet combines webhook handling with API orchestration. "Probe SDK Preflight Readiness Gate" runs browser, device, and network diagnostics before a meeting or video session workflow launches.

*Authentication.* The index offers three OAuth patterns. Server-side jobs with account-level credentials are the subject of "Backend Automation (S2S OAuth)", S2S being short for Server-to-Server. Account OAuth combined with event-driven backend processing is the subject of "Server-to-Server OAuth with Webhooks". User-level OAuth for multi-tenant SaaS apps is the subject of "SaaS App OAuth Integration". When a scope or token does not match, the guide to open is "Token and Scope Troubleshooting".